**Reading the start and end of a Claude citation range**

A range from 0 to 20 in a Claude API citation to plain text covers characters 0 through 19, because the end position is excluded. The same exclusive end applies to the other two location types. What differs is the starting number. Counting begins at 1 for PDF page numbers, so a range from 1 to 2 means the first page only. Counting begins at 0 for character indices and for content block indices, which refer to positions in a custom content document's `content` list.